**`gen_ai.tool.call.arguments` and its partner attribute**

`gen_ai.tool.call.arguments` is the attribute on a tool span that shows the arguments of one tool use in a Claude Managed Agents session. The result of that tool use is on the same span, in `anthropic.tool_result.content`. Both need the Full content mode of OpenTelemetry tracing, in which spans include prompts and responses. When content exceeds the span's limit, tool spans drop blocks from the end of the result and `anthropic.content.truncated` is set to `true`.